Cloud sessions in Claude Code were improved in version 2.1.346 for the case where the user's network settings block a site. In such a session, Claude now has two options. It can use an allowed official source for the same thing, or it can ask the user to allow the blocked site.